`ant messages create` sends a Messages request to Claude from the Claude Platform command-line tool, and adding `--workspace-id` runs that request in a chosen workspace. The call below targets the model `claude-opus-5-6`, sets `--max-tokens` to 1024, and passes one user message. The workspace value must be a `wrkspc_...` ID.

```bash
ant messages create \
  --workspace-id wrkspc_01... \
  --model claude-opus-5-6 \
  --max-tokens 1024 \
  --message '{role: user, content: "Hello, Claude"}'
```